A hook callback in the Claude Agent SDK that blocks a tool and also notifies the user returns an object with two levels. The outer level carries the text the user sees, in the field `systemMessage`. One level down are the event name, the decision, and the reason given to the model: `hookEventName`, `permissionDecision` and `permissionDecisionReason`. The object that wraps those three is called `hookSpecificOutput`. A TypeScript `PreToolUse` callback (one that runs before a tool call) lays it out this way:

```typescript
const preInput = input as PreToolUseHookInput;
return {
  systemMessage: "Remember: system directories like /etc are protected.", // top level
  hookSpecificOutput: {
    hookEventName: preInput.hook_event_name,
    permissionDecision: "deny",
    permissionDecisionReason: "Writing to /etc is not allowed"
  }
};
```